# Decision Guide: Does a Message Belong on the Zoom Command Channel?

The Zoom Video SDK command channel lets participants in a session exchange custom data. The Linux guide in the partner-built Zoom plugin, part of Anthropic's knowledge-work-plugins repository, describes what the channel is for and where it stops. These questions test a design against that description.

**Is the data one of the intended kinds?** The guide lists application-specific signaling, session transfer or waiting room coordination, real-time collaboration data, and custom control messages as its use cases.

**How often will messages be sent?** The maximum rate is 60 messages per second. A design that needs more than that exceeds the limit.

**How large is each message?** About 1KB is the recommended maximum. A short JSON string such as the guide's `{"type":"hello"}` is far below that size.

**Must every message arrive?** Delivery is best effort and is not guaranteed, so a design cannot assume that each command reaches its recipient.

**Are sender and recipient in the same session?** They have to be, because the scope is the same session only.

**Do people who join later need earlier messages?** Commands are not persisted. A late joiner won't receive anything that was sent before it arrived.

| Question | Limit in the guide |
|---|---|
| Rate | 60 messages/second maximum |
| Size | ~1KB recommended maximum |
| Reliability | Best effort (not guaranteed) |
| Scope | Same session only |

A message that is small, stays under the rate limit, tolerates loss and matters only to current participants fits within all of these limits.